`errors.jsonl`, the sidecar file kept for each variant in a `/claude-api hillclimb` run, matters for budget tracking because it records the billed `usage` of failed attempts. Failed spend is still spend. When a hill-climb on a Claude-powered app is tracked against a budget, the cumulative figure is `sum(cost_usd)` over every round's `vN/results.jsonl`, with the failed-attempt usage from each `errors.jsonl` added on. The total is never held as a maintained counter.